**Q: I believe skill-creator doesn't strictly require a separate grader agent and that Claude can do the grading itself. Have I got that right?**

You have. The skill-creator skill in Anthropic's claude-plugins-official repository tells Claude to "spawn a grader subagent (or grade inline)", so either route is allowed. The grading job is described the same way for both: read `agents/grader.md`, evaluate each assertion against the run's outputs, and save the results to `grading.json` in each run directory. Assertions are the quantitative checks drafted for each test case while the runs were in progress. Grading is the first thing Claude does once all the runs are done, ahead of aggregating the results into a benchmark.